As a reference subject for Claude Enterprise MCP tunnels, Network requirements consists of hostnames, ports, and forward proxy settings. Related constraints on reaching MCP servers belong to the tunnel's limits. There, the proxy connects to MCP servers over IPv4 only and only to addresses in an allowed range, logging `IP validation failed` for any other address. The RFC 1918 private ranges are the only ones allowed by default, and an operator can allow another range.